A controller with no subprocessor list does not know who touches its data, and one with no audit rights cannot verify anything. The fixes Claude is told to require from the vendor are, for the first gap, a published current list with advance notice as the playbook sets out and, for the second, an independent audit report at the very least. They belong to the controller-side protective review, built on the view that vendor Data Processing Agreements try to give the controller nothing, in the `dpa-review` skill of Anthropic's claude-for-legal privacy-legal plugin.